**Q: Python MCP server for Claude file transfers returns `500`. Log says "Task group is not initialized". Cause?**

You mounted the server's `app` in another app. That pairing of a `500` response and the log line "Task group is not initialized" points to the mount, and the fix is to serve `app` as its own process.

This applies to a Python server whose tools receive files from Claude or return files to it through `io.modelcontextprotocol/files`, an experimental MCP extension. After you move `app` to its own process, send a call with `curl` to test the server on its own, and then test it in Claude Code.